**Any fine print on zero data retention with `browser_toolset_20260801`?**

There is one qualifier: restrictions apply to Covered Models. Subject to those restrictions, Claude's browser use tool is eligible for zero data retention (ZDR).

It is a client-side tool. Your application runs the browser and executes each call, so Anthropic does not run the browser actions. Page content does travel to the API when you return it in `tool_result` blocks, such as the text from a `read_page` call, and Anthropic does not retain that content beyond standard API handling. Check whether the model you plan to use is a Covered Model before relying on the eligibility.